The comps-analysis skill in Anthropic's anthropics/financial-services repository has Claude start the Operating Statistics & Financial Metrics part of a comparable company analysis with seven core columns. They are Company; Revenue, which can be LTM (last twelve months), quarterly or annual depending on context; Revenue Growth, the year-over-year percentage change; Gross Profit, revenue minus cost of goods sold; Gross Margin, gross profit divided by revenue; EBITDA, earnings before interest, tax, depreciation and amortization; and EBITDA Margin, EBITDA divided by revenue.